Last week Tomás began listing his recipe-scaling plugin and stopped halfway when a kitchen shift ran long. Now he is back at his laptop and plans to start over from a blank form, pointing at the same GitHub repository and the same folder.

Starting over is the wrong move in the developer portal for Anthropic's directory, the catalog from which people add plugins on claude.ai. An organization can have only one submission for each repository and folder, so a second one for the recipe plugin isn't allowed.

Tomás should go to claude.ai/directory/manage, open **Submissions**, and select the existing submission to continue it. **Submit new** is the right choice for a different plugin folder, even one in the same repository, because each plugin folder is its own submission.